A theater's publicity coordinator runs two ad campaigns for the new season. Hardly anyone sees the first. Plenty of people see the second, but few click on it. The performance-report skill in Anthropic's Marketing plugin treats these as problems at two different funnel stages, each with its own optimization levers, meaning the things a marketer can change. The first campaign shows the Awareness-stage signals of low impressions and low reach, and the levers there are budget, targeting, channel mix and creative format. The second shows the Interest-stage signals of low CTR (click-through rate) and low engagement, and the levers there are ad creative, headlines, content hooks and audience targeting. She would therefore look at spending and channels for the first campaign, and at headlines and hooks for the second.